**What should I tell Claude if I want a territory review deck I won't have to rebuild?**

Send the request inside your sales project in Claude, where your files and instructions already live, and cover four things. Name the meeting and audience, such as Wednesday's review with your manager and sales leadership. Set the format: nine editable slides, at most one chart per slide, and titles that state each slide's point. List the sources, for example the open-pipeline, closed-won and closed-lost reports in Salesforce, plus last quarter's deck and the stage definitions in the project. Finally, ask for the report name and pull date in every footer, assumptions on the last slide, and an on-slide note wherever a figure is missing or a deal has changed forecast category since last quarter.